**Q: We store Claude conversations and send them back on later turns. Some advisor results contain a long unreadable string. A colleague wants to decode it, or at least trim it to save space. Is either okay?**

Neither is. In the beta Claude Messages API (`POST /v1/messages`), that string is the `encrypted_content` of an `advisor_redacted_result` block, one of the shapes that an `advisor_tool_result` can contain. It is an opaque blob holding the advisor tool's output. The rule is to round-trip it verbatim: when it goes back to the API, it must be exactly the value that you received. Do not inspect it and do not modify it, which rules out both decoding and trimming. Save the string unchanged in your conversation store.